**Questions and answers: tool names and data handling in the Xero plugin for Claude**

*How many tools does the plugin have?*
The Xero plugin's page in the Claude marketplace lists 20 tools, the named operations through which Claude reaches Xero data.

*Do the names follow a pattern?*
Almost all of them do. Nineteen of the 20 start with `get_`. Only `show_invoices_summary` departs from that prefix.

*Is there a spelling to watch for?*
Yes. The tools that concern the organisation are written the British way, as "organisation":

```
get_organisation_info
get_organisation_financial_year
get_connected_organisations
```

The first two use the singular form and the third uses the plural.

*Which tools deal with accounting records and reference data?*
Five of the 20 fall under that heading:

```
get_chart_of_accounts
get_bank_account_transactions
get_tracking_categories
get_contacts
get_1099_report_summary
```

Of these, `get_1099_report_summary` is the only one with digits in its name.

*Can Claude change anything in Xero through the plugin?*
The listing's wording is "Claude connects with read-only access." Reading the chart of accounts, contacts or bank account transactions is within that scope, while writing to them is not.

*What happens to the data that Claude retrieves?*
According to the listing, "Any data retrieved is used only to respond to your questions and is never stored between sessions." The sentence makes two commitments, one limiting the purpose of the data to answering the user and one ruling out storage between sessions.